**Q: My understanding is that `dashboard_meetings:read:admin` includes participant quality data and post-meeting feedback, not just a meeting list. Can you confirm?**

Confirmed. In the Zoom plugin for Claude (anthropics/knowledge-work-plugins), the classic OAuth scope `dashboard_meetings:read:admin` is described as "View all users' meetings information on Dashboard", and it has eight associated APIs. List meetings, Get meeting details and List meeting participants cover the basics. Three APIs deal with QoS (quality of service): Get meeting participant QoS, List meeting participants QoS and List meeting participants QoS Summary. The remaining two are Get meeting sharing/recording details and Get post meeting feedback.